**Q: My team tracks a pile of numbers with no structure. How does the metrics-review skill arrange them, and what if we've never ranked them?**

Anthropic's metrics-review skill, part of the Product Management plugin, structures a review around a three-level hierarchy. At the top sits the North Star metric, the single metric that best captures the core value the product delivers to users. Below it are the L1 health indicators: acquisition, activation, engagement, retention, revenue and satisfaction. The bottom level holds L2 diagnostic metrics, which are used for drill-down.

For a team that has not defined its hierarchy, the skill tells Claude to help identify the North Star and the key L1 metrics first, before proceeding with the rest of the review.